To keep a self-hosted Claude Managed Agents session (beta) from sending changes to an Anthropic-hosted memory store, restrict how the store is attached. Writes authenticated with the per-session credential `secret` (C# and Go: `Secret`) are then rejected at the endpoints, nothing in the store's local directory gets uploaded, and the `edit` and `write` tools decline to write there. The local copy in the sandbox can still be altered by other means. This access level is `read_only`.